To choose how many tokens Claude spends on one Messages API request, a Python developer passes an effort level alongside the model, the token limit and the messages. The level goes inside a dictionary under the key `effort`, and that dictionary is the value of the `output_config` argument. Below, claude-opus-5-6 answers the text in `prompt` at the `high` level.

```python
client = anthropic.Anthropic()

response = client.messages.create(
    model="claude-opus-5-6",
    max_tokens=16000,
    output_config={"effort": "high"},
    messages=[{"role": "user", "content": prompt}],
)
```